`/one-pager [company]` is the command in Anthropic's Investment Banking Plugin (anthropics/financial-services repository) that creates a one-page strip profile, a company profile for pitch books. A call looks like this:

```
/one-pager Target
```

The output is a single-slide company profile built on a PPT template. It has four quadrants, Overview, Business, Financials, and Ownership, and it respects the template's margins and branding.